**`STACK.md` in anthropics/oncall-kit**

`STACK.md` is the capability → connection map in anthropics/oncall-kit: it records which connection or channel serves each on-call capability. In the fictional run1-webshop example it is the output of Phase 0, called Discover, and is written at the Phase 0 gate. Its header line gives the generation date, the channel and the prober:

```
Generated: 2026-06-02 · Channel: #checkout-oncall · Probed by: oncall-setup
```